Signing in again has changed nothing. The developer of a crossword-clue generator has run `ant auth login` twice, yet `ant`, the Claude Platform command-line tool, still behaves as though it were using some other credential. Her shell startup file has collected exports from years of side projects, and she has not read it lately.

One possible cause is an environment variable, which can take precedence over the login that `ant auth login` created. The tool has a check for this case:

```bash
ant auth status
```

The command prints a warning when an environment variable is overriding the login. It also shows which organization and workspace she is logged in to. If the warning appears, the variable set in her shell is the thing to fix, because the login is being overridden. Environment variables and the login are both part of an ordering of credential sources known as credential precedence.